**Stopping Claude Desktop Code sessions from running on the device**

Users end up with no way to start a Code session in Claude Desktop, local or remote, if local sessions are switched off while SSH remote sessions are off as well. The first step in removing local sessions is therefore to confirm that the required hosts are covered by whichever `sshHostAllowlist` applies on the device. With that confirmed, the administrator turns off on-device Code sessions by giving this key the value `true`:

```json
"disableDesktopLocalSessions": true
```